# Decision guide: the Platform Zero Data Retention terms and who accepts them

Companies on Claude Platform accept the **Platform Zero Data Retention terms** in Anthropic's Verification Portal when they offer zero data retention (ZDR) to their customers, known as end customers. Three questions settle whether the terms are needed for an offering, where to accept them, and who does it.

## Can your end users direct or prompt the model?

End users are the people outside your company who use your product or service. If they can't direct or prompt the model, classify each offering in your product. Should your Anthropic account team confirm that all you have are non-promptable offerings, those offerings don't need the terms. The confirmation comes from the account team, so your own classification isn't enough. Put three more questions to them as well: how the eligibility check applies to you, how to separate traffic, and how many user profiles you need.

## Are your organizations linked in the portal?

If they are, accept a single time, from an organization on the Claude API. Coverage then depends on two properties of each linked organization.

| Linked organization | Covered by that acceptance? |
| --- | --- |
| Set to **Customer use** and not HIPAA-ready | Yes |
| HIPAA-ready | No |
| Not set to **Customer use** | No |

For an organization on a cloud platform, ask your account team to check the **Customer use** setting.

## Who has the right roles?

Choose someone who is an admin in every linked organization. You can leave three kinds out of that test: organizations on Microsoft Foundry, on Claude Platform on AWS, and on Claude Models on Google Cloud (Anthropic managed).